Reports on activity, leasing activity and leasing expiry each have a named tool in one commercial leasing plugin for Claude. The activity report tool is `dm_reports_get_activity_report`, the leasing activity one is `dm_reports_get_leasing_activity_report`, and the expiry one is `dm_reports_get_leasing_expiry_report`. These three reporting tools come with the Yardi Deal Manager plugin, listed in the Claude marketplace.